Staff at an online stationery shop paste query output into a chat so Claude can sort it. The developer would rather have Claude fetch rows and process them in a script. Programmatic tool calling on the Claude API does this: a tool marked with `allowed_callers` can be called from the code execution container. Both entries go in `tools`:

```python
tools = [
    {"type": "code_execution_20260120", "name": "code_execution"},
    {
        "name": "query_database",
        "description": "Execute a SQL query against the sales database. Returns a list of rows as JSON objects.",
        "input_schema": {
            "type": "object",
            "properties": {
                "sql": {"type": "string", "description": "SQL query to execute"}
            },
            "required": ["sql"],
        },
        "allowed_callers": ["code_execution_20260120"],
    },
]
```

The description states the JSON output so the result can be parsed in code. Tool version `code_execution_20260120` or later is required. Claude Opus 5.6 supports the feature, while Claude Haiku 4.5 doesn't. `allowed_callers` is guidance rather than a security boundary, so the client should still handle a direct call.